**Decision guide: which endpoint type for Claude Models on Google Cloud (Google managed)?**

Claude Models on Google Cloud (Google managed), which Google runs on Agent Platform, has three endpoint types: global, multi-region and regional. SDK users select one through the region value given at client creation. For cURL users, the type determines the host and the `locations` segment of the URL.

The deciding question is where requests are allowed to go.

**Anywhere is acceptable.** Choose the global endpoint, which is the recommended type. Its region value is `"global"` and its host is `aiplatform.googleapis.com`. Requests go to any region that has capacity available, so it fits when data residency is flexible and maximum availability is the goal.

**They must stay within the United States or the European Union.** Choose a multi-region endpoint. The value `"us"` uses `aiplatform.us.rep.googleapis.com`, and `"eu"` uses `aiplatform.eu.rep.googleapis.com`. Any region inside that geography can receive the request, which gives higher availability than one region alone.

**They must stay in one region.** Choose a regional endpoint by naming the region, for example `"us-east5"` or `"europe-west1"`. The host has the form `{region}-aiplatform.googleapis.com`, and requests go nowhere else. This type is meant for single-region data residency or strict compliance mandates. It serves only Claude Sonnet 4.6 and earlier models.

Price is the second consideration. On Claude 4.5 and later models, both multi-region and regional endpoints cost 10 percent more than global ones. In the regional case, that premium reflects the infrastructure costs of dedicated regional capacity.